A strategy manager at a software company drafts market memos with Claude, and her director keeps asking where each number came from. She wants established industry research inside those drafts, with the origin of every figure shown. IDC Quanta, listed in the Claude marketplace on claude.com, addresses this. It is a connector, meaning an integration that links Claude to an outside service, and the service here is IDC's research library. According to the listing, IDC research and data get embedded into answers, outputs and artefacts, with every figure cited to its source. To set it up, she opens the IDC Quanta page at claude.com/marketplace/plugins/idc-quanta-connector and chooses "Add to Claude". The connector retrieves only IDC content that she is entitled to.